**Q: Which mismatch classes land in the Data problems table in morning-plant-pulse?**

Claude for Manufacturing's morning-plant-pulse skill sorts mismatched keys from the export join into numbered classes and routes each class before any row gets a number. Six classes go into the numbered Data problems table and its count: 1 (orphan), 2 (format drift), 3 (leading zeros), 4 (revision suffix), 5 (case and whitespace) and 8 (duplicate key). Class 7, date window, goes to the coverage line in the freshness banner and is not a numbered row. Class 6, the genuine one-sided record, follows its own rule and is normally kept out of the table.